Reproducibility in a p5.js artwork depends on always using a seed, and Claude is told to hand that seed to two functions rather than one. The value can be a fixed number such as 12345 or a hash from user input.

```javascript
let seed = 12345; // or hash from user input
randomSeed(seed);
noiseSeed(seed);
```

This seeded randomness is a technical requirement of the algorithmic-art skill in Anthropic's anthropics/skills GitHub repository, which calls it the Art Blocks pattern.